**/schedule in Claude Cowork**

`/schedule` sets up a recurring task when typed in the Claude Cowork prompt; opening Scheduled in the Cowork sidebar is the other route. For quarterly call themes with the `/call-summary` skill:

```
/schedule Every Monday at 9am, if a new quarter folder exists under Calls, run /call-summary on the previous quarter's folder and write the themes brief there. Include a section on what's new versus last quarter.
```

Scheduled like this, the themes arrive before planning, when they are most useful.